`Anthropic\Client` is the class that PHP code instantiates to call Claude models with the Anthropic PHP SDK. The SDK is the Packagist package `anthropic-ai/sdk`, and the install command `composer require "anthropic-ai/sdk" "guzzlehttp/guzzle:^7"` adds Guzzle 7 beside it. A script loads `vendor/autoload.php`, imports `Anthropic\Messages\Model` for the Claude Opus 5.6 constant, and calls `$client->messages->create` with named arguments.

```php
<?php

require 'vendor/autoload.php';

use Anthropic\Client;
use Anthropic\Messages\Model;

$client = new Client();
$message = $client->messages->create(
    model: Model::CLAUDE_OPUS_5_6,
    maxTokens: 1024,
    messages: [['role' => 'user', 'content' => 'Hello, Claude']],
);
print_r($message->content);
```